**Is the limit still three sign-ins across all the Claude apps?**

*I tell my team on Claude for Government that they get three active sign-ins in total, and that a fourth kicks out their oldest one. Still right?*

Both parts are out of date. Claude for Government release 2026.09.04.1 replaced the limit of 3 active app sign-ins shared across the Claude apps with a limit of 6 in each app, so a member's sign-ins are counted app by app. The same release changed which sign-in gets dropped. When a new sign-in goes over the limit, the one closest to expiring is signed out instead of the oldest one.